Log files pile up unread at a seed-catalog retailer, on the machines that give Claude private access to its germination-data tools. The developer setting up monitoring wants to know what deserves an alert and which logs would matter in an incident.

This deployment is an MCP tunnel on Claude Platform (research preview), and its logs serve two purposes. Day to day, alerts should fire on warnings, errors and unusual traffic patterns from the tunnel stack.

After a suspected breach, logs gate the return to service. Three sources get inspected: the proxy, cloudflared and the MCP servers. The review covers the window of suspected compromise, and it happens before the replacement tunnel is brought online. It's the last of the six breach-response steps. Claude Enterprise has its own steps for responding to a compromised tunnel.